**Replay after a rejected async result**

Replay is the recovery step for Claude Messages API message threads (beta) when a continue request with an async tool result gets a 404 `thread_not_found`. Send your own copy of the conversation, plus the result, as a new create request. Keep the handler in place afterward: the new thread can also expire, and on some threads every request with a later result fails the same way.

```python
reply = client.beta.messages.create(
    model="claude-opus-5-6", max_tokens=16000,
    system=SYSTEM, tools=TOOLS,
    messages=history + new_messages,  # new_messages holds the result
    thread={"type": "create"},
    betas=["message-threads-2026-08-12"],
)
```